A newsroom developer runs a fact-checking agent overnight with Managed Agents (beta). Her script saves every message the agent emits, so editors open a long file and hunt for the conclusion. She wants only the last thing the agent said, and she wants the script to exit when the work stops.

The session event stream handles both. In Python, she overwrites one variable on each non-empty `agent.message` event and leaves the loop when `session.status_idle` arrives:

```python
def text_of(content):
    return "".join(b.text for b in content or [] if b.type == "text")

answer = ""
with client.beta.sessions.events.stream(session.id, betas=BETAS) as stream:
    for ev in stream:
        match ev.type:
            case "agent.message":
                if text := text_of(ev.content).strip():
                    answer = text
            case "session.status_idle":
                break
```

The emptiness check stops a message with no text from erasing the saved answer. `BETAS` is the betas value passed on each call.